Advisors read an action-item list one item at a time, so a blanket remark at the bottom that no updates are available leaves each item without an answer. The fix is a per-item status beside every entry, drawn from what the CRM record shows: done, not done, or no update since it was logged. Inferring completion from a later note is forbidden, as is recapping any meeting absent from the CRM. These rules govern the CRM recap in the `estate-and-tax-brief` skill of Anthropic's Claude for Financial Advisors plugin.